Server-Sent Events (SSE) is the format in which the Claude API returns a streamed response to a client that uses raw HTTP in place of an SDK. Every event consists of an `event:` line giving the event name and a `data:` line holding a JSON object. That object's `type` field repeats the event name:

```
event: message_stop
data: {"type":"message_stop"}
```